**Q: If I go with the webhook for my plugin in Anthropic's directory, does that turn off scheduled checks? What are my choices here?**

Scheduled checks keep running either way. On the **Review and submit** step in the developer portal, the setting **How new versions reach the directory** offers two options: **GitHub push webhook**, which is selected by default, and **Scheduled check only**. With both options, the directory also checks the tracked branch or tag (the one it follows for new versions of your plugin) for new commits on a schedule. The webhook is an addition to that schedule. Setting it up requires admin access to the repository on GitHub.